**Targeted cost control without cutting off the organization**

Precise control over who can spend how much, with no risk of stopping the whole organization when one limit is hit, comes from starting with caps on groups and on individual users. An outlier, for instance a non-technical PM needing Claude Code for one project, gets a personal override of the group cap. An organization-wide level also exists, and a group can optionally share one monthly amount through a pooled budget. These are the spend limits of Claude Enterprise, its main consumption control; the group level relies on role-based access controls (RBAC).